**Two PHP clients for global and US Claude traffic on Bedrock?**

*I assumed each endpoint type has its own factory method, so I planned to build two clients.*

The same factory, `Bedrock\Client::fromEnvironment()`, serves both. On Amazon Bedrock's `bedrock-runtime`, the `model` argument selects the endpoint type:

```php
<?php

use Anthropic\Bedrock;

$client = Bedrock\Client::fromEnvironment();

$message = $client->messages->create(
    maxTokens: 256,
    messages: [
        ['role' => 'user', 'content' => 'Hello, world']
    ],
    model: 'us.anthropic.claude-opus-4-6-v1',
);
```

That ID reaches the US regional endpoint, provided the request goes to a region that `us.` covers, such as `us-west-2`. Use `'global.anthropic.claude-opus-4-6-v1'` for the global endpoint. Since Claude Opus 4.6 is among the models numbered 4.6 or lower, pin the PHP SDK to a version before the `2026-10-21` API default, which can trigger a 400 error on Bedrock.